**Four slips when returning a text editor result, and the corrected Python request**

A first integration of Claude's text editor tool, which lets Claude view and edit files through your code, can go off pattern in small ways.

1. *Adding an input schema.* The tool is schema-less. For Claude 4 and later models, `type` and `name` are enough.
2. *Passing only `content.input` to the handler.* The standard loop over `response.content` checks `content.type == "tool_use"` and calls `handle_editor_tool(content)`, your dispatch function, with the whole block.
3. *Using the message's `msg_` identifier as `tool_use_id`.* The value is `content.id`, the identifier of the `tool_use` block.
4. *Sending the result alone.* The follow-up keeps the previous messages, adds the `assistant` turn, ends with the `user` turn, and repeats `tools`.

```python
client = anthropic.Anthropic()

response = client.messages.create(
    model="claude-opus-5-6",
    max_tokens=1024,
    tools=[{"type": "text_editor_20250728", "name": "str_replace_based_edit_tool"}],
    messages=[
        # Previous messages...
        {"role": "assistant", "content": [
            {"type": "text", "text": "I found the syntax error in your primes.py file. In the `get_primes` function, there is a missing colon (:) at the end of the for loop line. Let me fix that for you."},
            {"type": "tool_use", "id": "toolu_01PqRsTuVwXyZAbCdEfGh",
             "name": "str_replace_based_edit_tool",
             "input": {"command": "str_replace", "path": "primes.py",
                       "old_str": "    for num in range(2, limit + 1)",
                       "new_str": "    for num in range(2, limit + 1):"}},
        ]},
        {"role": "user", "content": [
            {"type": "tool_result", "tool_use_id": "toolu_01PqRsTuVwXyZAbCdEfGh",
             "content": "Successfully replaced text at exactly one location."},
        ]},
    ],
)
```

The last turn is how success is reported. It has the `user` role, carries a `tool_result` block with a short status string, and uses the same `toolu_` identifier that appears in the turn above it.